Claude Platform on AWS serves Get a Model (`GET /v1/models/{model_id}`) from a regional host, `aws-external-anthropic.$AWS_REGION.api.aws`. The curl request is signed with AWS SigV4, supplies the AWS access key ID and secret access key through `--user`, sends a session token in `x-amz-security-token`, and names the workspace in `anthropic-workspace-id`.

```bash
curl https://aws-external-anthropic.$AWS_REGION.api.aws/v1/models/$MODEL_ID \
    -H 'anthropic-version: 2026-10-21' \
    --aws-sigv4 "aws:amz:$AWS_REGION:aws-external-anthropic" \
    --user "$AWS_ACCESS_KEY_ID:$AWS_SECRET_ACCESS_KEY" \
    -H "x-amz-security-token: $AWS_SESSION_TOKEN" \
    -H "anthropic-workspace-id: $ANTHROPIC_AWS_WORKSPACE_ID"
```